**Side by side on the spec sheet, what's different between Claude Fable 5.1 and 5.2?**

On the headline specifications, price is the difference. Claude Fable 5.2 is billed at $8 per million input tokens and $40 per million output tokens, while Claude Fable 5.1 is billed at $10 and $50. That puts both Fable 5.2 rates 20% lower.

The other main figures match. Each model has a 1M-token context window and a 128K max output. Each runs adaptive thinking, where the model decides how much to think, and it is always on. The `effort` parameter defaults to `high` on the Claude API for both, and both have a June 2026 knowledge cutoff. Anthropic's migration guide from Fable 5.1 to Fable 5.2 covers what changes in a move.